**Refresh** is the Verification Portal action that an admin clicks on a linked cloud account, meaning an AWS account, Google Cloud project, or Azure subscription that has been linked to an organization. A refresh can end without linking a Claude Platform organization. No single remedy covers that outcome, because the right step depends on the message that the portal shows. One message reports that no Claude Platform organization was found for the account. The other reports that the organization is already managed under another Verification Portal profile.